**Q: How much more usage does Claude Max get vs Pro?**

Five times as much. The Claude Max plan includes five times the Pro plan's usage, and that multiple applies both every five hours and every week. The higher limits mean fewer interruptions, so you can stay with deeper and more extensive work for longer. Max is still a limited plan, though, and some people outgrow it. If five times Pro's usage turns out to be too little for your workload, the Ultra plan is the option for people who need more usage than Max provides.